**Q: I think my university signed a Claude Enterprise deal for the campus. Should my lab still go ahead and apply for the Claude Team plan for scientists?**

Check with your institution first. The Claude Team plan for scientists is meant for small research groups whose institutions don't have an enterprise agreement in place. If your campus does have a Claude agreement, contact your account administrator. Should it turn out that no agreement exists and the institution itself is interested in Claude Enterprise, it can contact Anthropic at claude.com/contact-sales, and a member of the team will get in touch.